**Q: Is there extra horsepower under the hood of Claude Mythos 5 that Claude Fable 5 doesn't have, like more context or a bigger output limit?**

No. Claude Mythos 5 is the same model as Claude Fable 5, and the two share their specifications and their pricing. A 1M-token context window, 128K max output and $10 / $50 per million input / output tokens describe Claude Mythos 5, so they describe Claude Fable 5 as well. What sets Mythos 5 apart is who it is offered to and for what purpose. Anthropic offers it for defensive cybersecurity work, to organizations verified through its verification programs, such as the Cyber Verification Program. One system card covers the safety evaluations and deployment decisions for both Claude Fable 5 and Claude Mythos 5.